A script that has to report what a given Claude model can do, and where its limits lie, does not need a hand-maintained list of those details. It can query limits and capabilities programmatically, including those of the legacy model Claude Opus 5.5 (`claude-opus-5-5`). The Claude Platform interface that serves this purpose is the Models API.